**Q: My session hangs with `tool 'repl' not owned by this runner` after I removed the tools line from the docker-memory demo's agent. What did I break?**

You removed the pin that matches the agent's tools to what the container serves. In the claude-quickstarts docker-memory demo, the agent in `agents/memory-demo.md` sets:

```yaml
tools: [{type: agent_toolset_20260401}]
```

That is the toolset that `worker.py`, the program running in each session's container, serves. A server-default toolset includes tools the worker does not own, and the session stalls with the error you saw. Put the pin back in the agent file and run `ant apply` again to publish the change.